Done, now, next and warn are the four labels on a set of status pills that let someone take in a project's progress at a glance. They appear on the tabbed status page that a plugin from the Claude plugin marketplace generates and publishes to claude.ai as an artifact. That plugin is Project Artifact.